Sovereign credit context is added to a bond futures basis analysis just before the report is synthesized in the LSEG Financial Analytics Plugin. The sovereign depends on the contract: for example, a Bund future calls for "DE", while a Treasury future calls for "US". Under the plugin's `/analyze-bond-basis` command, Claude gets this context by calling the tool `credit_curve` for that sovereign.